**Could someone show a complete chat function in TypeScript that uses Claude API compaction? I get the pieces but not how they fit.**

Compaction (beta, on Fable / Mythos 5/5.1/5.2, Opus 4.6+, and Sonnet 4.6+) summarizes earlier context server-side at a default trigger of 150K input tokens. A working loop looks like this:

```typescript
import Anthropic from "@anthropic-ai/sdk";

const client = new Anthropic();
const messages: Anthropic.Beta.BetaMessageParam[] = [];

async function chat(userMessage: string): Promise<string> {
  messages.push({ role: "user", content: userMessage });

  const response = await client.beta.messages.create({
    betas: ["compact-2026-01-12"],
    model: "claude-opus-5-6",
    max_tokens: 16000,
    messages,
    context_management: {
      edits: [{ type: "compact_20260112" }],
    },
  });

  messages.push({ role: "assistant", content: response.content });

  const textBlock = response.content.find(
    (b): b is Anthropic.Beta.BetaTextBlock => b.type === "text",
  );
  return textBlock?.text ?? "";
}
```

Each call adds the user message, sends the history, and stores the full `response.content` so any `compaction` block is preserved. The type guard then finds the text block, and the function returns an empty string when there is none.